**A small Python calculator for Claude prompt-cache break-even**

This function prices a run of Claude API requests that share a prefix, in multiples of base input price. It assumes one cache write followed by reads that all arrive before the entry expires.

```python
def cached_cost(n, write, read):
    return write + (n - 1) * read

cached_cost(2, write=1.25, read=0.1)  # 1.35 vs 2 uncached
cached_cost(2, write=2.0,  read=0.1)  # 2.1  vs 2 uncached
cached_cost(3, write=2.0,  read=0.1)  # 2.2  vs 3 uncached
```

**Choosing `write`.** It follows from the TTL (time to live) in the marker you send:

```json
"cache_control": {"type": "ephemeral"}
"cache_control": {"type": "ephemeral", "ttl": "1h"}
```

The first line omits `ttl` and gets the 5-minute default, so `write=1.25`. The second keeps the entry for an hour, so `write=2.0`.

**Reading the output.** With reads near 0.1×, the 5-minute TTL has paid off by the second request. The 1-hour TTL is still behind at two requests and needs a third.

**Choosing `read`.** No single value covers all models, and a cheaper read shifts the break-even totals proportionally.

| Models | `read` | Price |
|---|---:|---|
| Claude Fable 5.2, Claude Mythos 5.2 | 0.025 | $0.20/MTok |
| Claude Fable 5.1, Claude Mythos 5.1 | 0.025 | $0.25/MTok |
| Claude Opus 5.6, Claude Opus 5.5 | 0.05 | $0.20/MTok |
| Claude Sonnet 5.6, Claude Sonnet 5.5 | 0.05 | $0.10/MTok |
| Other models | about 0.1 | varies with base price |

Three requests on the 1-hour TTL with Claude Opus 5.6 come to 2.0 + 2 × 0.05 = 2.1. The multiplier and the dollar price rank differently: Claude Sonnet 5.6 has a higher multiplier than Claude Fable 5.2 and half its per-token read price.